A customer-support agent can issue refunds through a function in the shop's Python backend. The SDK runs that function automatically, yet some refund requests sit paused. The developer's approval code looks only at `agent.tool_use` and `agent.mcp_tool_use` events.

With the Claude Managed Agents session tool runner (`client.beta.sessions.events.tool_runner` in the Anthropic Python SDK), the developer's own event loop still sends confirmations, because the runner does not. A refund function is a custom tool, so its calls arrive as `agent.custom_tool_use` events. The branch that handles `evaluated_permission == "ask"` must be extended to cover them:

```python
def needs_decision(event) -> bool:
    return (
        event.type in ("agent.tool_use", "agent.mcp_tool_use", "agent.custom_tool_use")
        and event.evaluated_permission == "ask"
    )
```

When this check is true, the loop makes its allow or deny decision and sends the confirmation. It leaves running the refund function to the runner.